**Three things to send when skipping the SDK for vault calls**

Code that reaches Claude Managed Agents vaults (stores of Anthropic-managed secrets) or their credentials (single secrets) without an SDK supplies three headers. One carries the API key, either `Authorization: Bearer <key>` or `x-api-key`. Another is `anthropic-version`, with a value such as `2026-10-21`. Because Managed Agents is in beta, the third is `anthropic-beta: managed-agents-2026-04-01`. In Python or TypeScript, calls under `client.beta.vaults.*` get that beta header from the SDK.

```
GET /v1/vaults/{vault_id}/credentials
Authorization: Bearer <key>
anthropic-version: 2026-10-21
anthropic-beta: managed-agents-2026-04-01
```